"We have one onboarding project, so why are there two IDs for it?" asks the HR lead at a staffing company. Her developer's Claude spend chart draws one bar for an ID beginning `claude_proj_` and a second for an ID beginning `chan_`.

An upgrade explains it. In the Usage and Cost Analytics API's reports by project and project tag (beta, header `analytics-usage-cost-2026-08-24`), a project that was upgraded can be listed under both a `claude_proj_` ID and a `chan_` ID. This is expected, and the chart can sum both rows into one bar once the developer knows they belong together.

Names help with that matching. Get Project Usage is the call for `chan_` IDs, and Get Chat Project Usage covers `claude_proj_` IDs. A `chan_` ID might stay unnamed if the project is private, deleted, or has no name.